Row counts started going vague in a knitting-pattern helper. Right after each summary, the instructions that a knitter had received a minute earlier were available only in condensed form. The developer's code passed the complete chat to the summarizing call.

That is the cause. The Claude API summarizes every message that a compaction request contains, the newest ones included. Keep-tail compaction (beta, header `compact-2026-09-04`) protects recent turns by never submitting them: the request's `messages` hold only the older part of the history, and the returned summary block is then placed in front of the turns that were held back.

In the Python SDK the fix is one argument:

```python
summary = client.beta.messages.create(
    model="claude-opus-5-6",
    max_tokens=16000,
    betas=["compact-2026-09-04"],
    messages=older,  # not the whole history
    compaction={"type": "summarize"},
)
```

Here `older` is the history with the recent turns sliced off.